`input_json_delta` arrives once, complete, for each member's `input` when you stream a Claude Messages API response that calls the computer use or browser use client toolset (`computer_toolset_20260801`, `browser_toolset_20260801`). The beta header `fine-grained-tool-streaming-2025-05-14` isn't supported with these toolsets, and a request that sends it alongside a toolset entry is rejected with an `invalid_request_error`.